Two separate needs arise when an AI model has to work from Claude Platform material. One is a short guide to the Claude API that Claude itself can ingest, and the resource written for it is the API primer for Claude ingestion (https://platform.claude.com/docs/en/claude_api_primer). The other is an index of the documentation in a form optimized for LLMs, or large language models. That second need is met by llms.txt (https://platform.claude.com/llms.txt).